**Q: Does Prophecy DataGPT learn anything about our company's data over time?**

Prophecy says it does, through a knowledge graph. According to the company, its DataGPT plugin for Claude grows that graph from a company's catalogs, and the graph learns from every approved workflow. Two inputs are named, then: the catalogs the graph is built from, and the workflows that have been approved. Prophecy puts this among the features for data teams and IT, the same group it describes as reviewing and approving AI-built workflows.